`Anthropic::GoogleCloudClient` is a beta client in the Anthropic Ruby SDK for Claude Models on Google Cloud (Anthropic managed). It ships in the main `anthropic` gem and needs the `googleauth` gem. Supply the workspace ID by passing `workspace_id:` to the constructor or by setting the `ANTHROPIC_GOOGLE_CLOUD_WORKSPACE_ID` environment variable.

```ruby
client = Anthropic::GoogleCloudClient.new(workspace_id: "your-workspace-id")
```